**Q: Does `POST /v1/dreams` on the Claude API just hand back a job ID, or do I get more to work with?**

You get the whole dream object. A successful Create a Dream request in the Claude Dreams API (beta) returns HTTP 200 with JSON describing the dream, the asynchronous job that reorganizes a memory store. Its fields are:

- Identity: `id` (`drm_...`) and `type`, which is `"dream"`
- Timestamps: `created_at`, `ended_at`, `archived_at`
- Request settings: `inputs`, `instructions`, `model`, `output_behavior`
- Progress and results: `status`, `outputs`, `session_id`, `usage`, `error`

On creation, `status` is `pending` and `outputs` is empty. `model` always comes back as an object, even if you sent only a model ID. The API is in research preview, so this shape may change without the deprecation period for stable endpoints.